**Preparing an SSH host to use Google credentials**

Before Claude Code can sign in with Google on a Linux or macOS SSH host for Claude Desktop on third-party (3P), version 20.12914.0 or later, the host needs something that matches the configured credential kind. With a Google credentials file, the file must sit at the same location under the user's home directory on the host as it does on the device. With gcloud sign-in, or with an in-app Google sign-in that Claude Desktop doesn't pass along, the host needs the user's own gcloud sign-in, made in a terminal on that machine with:

```bash
gcloud auth application-default login --no-launch-browser
```